Two signing roots exist at a bike-share operator: last year's, which has expired, and its replacement, which nobody has yet added to Claude's connection to the dock-status tools. A developer needs to sign a new server certificate and wonders which root to use.

Neither qualifies yet. A server certificate that you issue for an MCP tunnel in Claude Enterprise needs an issuer that is active on the tunnel, meaning a certificate authority (CA) that has been added and is neither revoked nor expired. The old root is expired, and the new one has not been added.

The developer adds the replacement CA and signs with it directly, with no other signer in between. One more field needs a look afterward: the server certificate must carry an `AuthorityKeyIdentifier`, and its value has to equal the `SubjectKeyIdentifier` of the CA that signed it.